**Q: I already have a conversation going on a Claude SDK message thread helper. How do I run the tool runner on it?**

Create the runner from the thread object. Message threads are a Claude API beta (header `message-threads-2026-08-12`) that keeps the conversation on the server so each later request carries only new messages, and the helper has a method that gives you the SDK's beta tool runner on that same thread.

| SDK | Call |
| --- | --- |
| Python | `thread.tool_runner()` |
| TypeScript, Java | `thread.toolRunner()` |
| C# | `thread.ToolRunner(tools)` |
| Go | `thread.NewToolRunner(tools)` |
| PHP | `$thread->toolRunner()` |
| Ruby | `thread.tool_runner` |

In C# and Go you pass `tools` to the call. Go is the only SDK whose method name starts with `New`.